**Managed settings always win in Claude Code, right? So there's no point setting `disableRemoteControl` myself if my company has it at `false`.**

There is a point. Managed settings, which your organization deploys, normally override user, project, and local files, but a few keys that restrict a session are exceptions. For those, Claude Code accepts the stricter value from a scope that couldn't otherwise override the organization.

`disableRemoteControl` is one of them: `true` from any scope is honored despite a managed `false`, on Claude Code v2.1.339 or later. `disableClaudeAiConnectors` behaves the same way, with `true` from any scope holding against a managed `false`. You could put both in `~/.claude/settings.json`:

```json
{
  "disableRemoteControl": true,
  "disableClaudeAiConnectors": true
}
```